Image ads, video ads, story ads and collection ads are the four Snapchat ad formats that can be built from Claude, together with campaigns and ad squads, according to Markifact's Claude marketplace listing. None of those changes goes ahead until the user approves it, the company says. The tool that does the building is Markifact's Snapchat Ads MCP, and the plugin is named Snapchat Ads by Markifact.